**We already pay for Okta SSO. If we want Okta to control which MCP servers employees reach, is that included, and is there a limit?**

Issuing is included, with a cap. Okta supports the MCP Enterprise-Managed Authorization extension through Cross App Access (XAA) and is listed as Available for both issuing and accepting ID-JAGs. An ID-JAG, or Identity Assertion JWT Authorization Grant, is the token an MCP client requests from the enterprise identity provider and then exchanges for an access token.

For Identity Engine orgs, Okta SSO includes issuing up to 250 ID-JAGs per user per resource app per month. Going above that volume requires Okta for AI Agents. The accepting side, through Okta custom authorization servers, also uses Okta for AI Agents.